**Postmortem exercise: the backup finished, but nobody heard**

*Scenario.* An operations agent on the Claude Messages API uses async tools. Its `verify_backup` tool is answered immediately with a `tool_result` of `status: "running"`, and the outcome is sent later. Claude calls the wait tool, `wait`, when it has nothing to do until a result arrives.

*Sequence.* The application sent the first running result. Claude's response was empty, so the application dropped it from `messages`. The check then completed. A `user` message allows only one result for a given call, so the code joined the two texts in the existing block:

```json
{ "type": "tool_result", "tool_use_id": "toolu_04", "content": "Check 88 started, still running.\nCheck 88: 2 archives corrupt" }
```

The API accepted the request. Claude called `wait` and did not report the corrupt archives.

*Cause.* One block with the text of both results is valid for a final result, so no error pointed to the problem. The risk lies in the wording: in a block that began as the first running result, a statement that the work is still running can lead Claude to wait and leave the outcome unreported.

*Fix.* The final result replaces the block alone and keeps the identifier of the work:

```json
{ "type": "tool_result", "tool_use_id": "toolu_04", "content": "Check 88: 2 archives corrupt" }
```

*Limit of the fix.* The same rule must not be applied to a progress update, which is a later running result with interim output. That kind of block is merged with the new result so that its output survives. Phrases like "so far" may stay there, because the API informs Claude of a late result's `status`. If requests send `thread`, that field's rules need checking before an earlier message is changed.